Anthropic's "The AI-native SDLC playbook" gives its Design stage two measures, both read from git. The leading indicator is the elapsed time between the commit of intent.md (the captured idea) and the commit of spec.md (the requirements and design spec) for the same change, compared with the old requirements-plus-design cycle. The lagging indicator is requirements rework after build starts. A team counts it from git log as the spec.md commits dated after the first commit of plan.md, the implementation plan, for that change.